# Design note: restart policy for Claude Code self-hosted runners

**Context.** Our team is moving a Claude Code self-hosted environment from a single test host to production. Self-hosted environments are in public beta on Team and Enterprise plans. They run cloud sessions on our infrastructure through runner processes that poll Anthropic for work. During testing we restarted the runner by hand.

**Why runners stop.** A runner is not a process that stays up indefinitely, and the design has to expect these exits:

| Trigger | Log evidence |
|---|---|
| No session is left running, so the runner exits by design | `[runner:exit] account workload drained — exiting` |
| Contact with Anthropic was lost for a while, such as during host sleep, and the runner can exit when it next reaches Anthropic | `[runner:fatal]` with `runner record gone server-side` or `poll auth failed` |
| An Owner revoked the environment secret that the runner started with, so its next authenticated poll fails | `poll auth failed` |

**Decision.** Each runner is deployed under an orchestrator, meaning a system such as Kubernetes or Compose that supervises processes. The restart policy has two rules:

1. Restart the runner whenever it exits.
2. Wait longer between restarts when the runner keeps exiting right after it starts.

**Reasoning.** The first rule covers the drained exit and the lost-contact exit, since both leave us with a runner to start again. The second rule covers a runner that cannot stay up, for example one that is unable to create or write to its base directory and therefore exits at startup.

**Consequence for secrets.** Runners that the orchestrator restarts after a revocation need the new secret, so it has to be in place for them before the old one is revoked.